Beatriz administers Claude for a regional school district. In the past she often learned of a service problem only when teachers began calling, and she heard about product changes secondhand. A message about an incident has now landed in her inbox, and she wants to know whether such mail is expected.

It is. Claude for Government release 2026.11.24.1 added emails from Anthropic to administrators on two subjects: service incidents and product updates. The sender appears as **Claude for Government**, so that is the name to look for in an inbox. These emails are addressed to administrators, which makes Beatriz the person to pass relevant news along to teachers. She adds a mail rule that highlights messages with **Claude for Government** as the sender, so that an incident notice stands out from the day's other mail.